An instructor at a coding bootcamp is preparing a handout for a lesson in which students build a flashcard generator with Claude. The students bring all sorts of laptops, and one setup line won't fit them all. Each of them needs the `ant` CLI to find a Claude Console key in the `ANTHROPIC_API_KEY` environment variable in every terminal they open.

Students on bash append the export to their startup file and load it:

```bash
echo 'export ANTHROPIC_API_KEY=sk-ant-api03-...' >> ~/.bashrc
source ~/.bashrc
```

Students on zsh use a different file:

```bash
echo 'export ANTHROPIC_API_KEY=sk-ant-api03-...' >> ~/.zshrc
source ~/.zshrc
```

Windows students run:

```powershell
setx ANTHROPIC_API_KEY "sk-ant-api03-..."
```

The handout should add a reminder under the Windows line to open a new terminal, since the change takes effect only there.